Before implementing a call to the Zoom Clips API, a developer should open that operation's page on the Zoom API Hub and confirm the exact scopes it needs. The reason is that Clips scope names are set operation by operation and are frequently granular. This instruction comes from `clips.md`, the Clips reference in the rest-api skill of the partner-built Zoom plugin for Claude.